**Q: Do I have to loop over my Claude tools and embed them one at a time, then normalize the vectors myself?**

Neither step is needed with the setup in the Claude Cookbook recipe "Tool search with embeddings". Its Python code builds a list of texts and embeds the whole list in one batch:

```python
embedding_model = SentenceTransformer("sentence-transformers/all-MiniLM-L6-v2")

tool_texts = [tool_to_text(tool) for tool in TOOL_LIBRARY]
tool_embeddings = embedding_model.encode(tool_texts, convert_to_numpy=True)
```

`TOOL_LIBRARY` is the list of tool definitions, and `tool_to_text` is the recipe's helper that turns one definition's name, description and parameters into readable text. A single `encode` call handles every tool.

As for normalizing, the all-MiniLM-L6-v2 model returns normalized embeddings by default. The recipe relies on that later, when it computes cosine similarity between a query and the tools as a plain dot product.